**Summaries and signatures in thinking output**

Summaries and signatures are two documented aspects of the blocks that Claude's thinking feature adds to a Claude API response. Those blocks come in two kinds, thinking blocks and redacted thinking blocks. Claude Platform describes summaries and signatures as part of how these blocks work, next to the way the blocks stream and the way they are sent back. A developer learning to handle either kind of block has both aspects to understand.